Nadia manages an internal portal that shows a card for every Claude Platform workspace, with its name, color and any encryption key of the company's own. She has been typing these details in by hand whenever someone announces a new workspace.

The Claude Compliance API activity feed (`GET /v1/compliance/activities`) records a `platform_workspace_created` activity when a workspace is created. It carries `workspace_id`, the tagged ID of the new workspace, along with optional fields that fit her cards:

- `name` is the name of the workspace.
- `display_color` is its display color as a hex code, such as "#ACA1CC".
- `external_key_id` is the tagged ID of the customer-managed encryption key the workspace uses.

`external_key_id` is absent when the workspace has no such key. Because all three fields are optional, Nadia's portal needs a fallback for cards where one is missing.